The GoVola plugin, offered in the Claude marketplace on claude.com for finding flight offers, lists exactly one tool. That tool is named `search_flights`. It is the only entry under the Tools heading of GoVola's marketplace listing, which otherwise describes searching and comparing routes and prices across airlines.